**Q: What does a data-explorer playground look like on screen?**

The data-explorer template in the Playground plugin for Claude Code splits the page into a left side and a right side. A playground is a single HTML file in which the user configures something visually and then copies out a prompt. In this template, the controls panel sits on the left. The right side is stacked: formatted output goes on top, shown either as syntax-highlighted code or as a visual diagram, and the prompt output area goes beneath it. That lower area holds a "Copy Prompt" button, which lets the user take the generated prompt and paste it back into Claude.